A connector is an MCP server connected to your claude.ai account, and cloud threads in a Claude project get their MCP tools from connectors. When you add a connector, or reconnect one, a cloud thread picks it up after the next message you send to that thread. Cloud threads are the tasks Claude runs as cloud sessions from the project conversation. Projects are in public beta on the Pro, Max, Ultra, Team, and Enterprise plans.